**Restart required prompt or sign-in screen after leaving the admin console**

The **Restart required** prompt, or your organization's sign-in screen, is what Claude Desktop 2.37337.0 or later shows in one specific case. The device was moved off the Enterprise Admin Console, its profile has no key that restricts the deployment mode (or, for standard Claude Desktop, no `forceLoginOrgUUID`), and the user's sign-in to your organization has expired or you removed the user. The prompt or screen appears in place of the usual outcome, which is going back to the console's configuration at the next launch without asking.